**Q: If my authorization server offers more than one way to identify a client, which does an MCP client go for first?**

The auth reference in Anthropic's `build-mcp-server` skill gives a four-step client priority order:

1. Pre-registered credentials.
2. CIMD (Client ID Metadata Document), if the authorization server advertises `client_id_metadata_document_supported`.
3. DCR (Dynamic Client Registration), if the authorization server has a `registration_endpoint`.
4. Prompting the user.

So when a client has no pre-registered credentials and the server both advertises CIMD support and has a `registration_endpoint`, CIMD comes ahead of DCR. Asking the user is the last step in the order.